**I'm new to administering Claude Desktop. People keep asking whether Claude's built-in browser can reuse the logins from their normal browser. Is that possible?**

It became possible for third-party (3P) deployments in Claude Desktop v20.12914.0 (2026-12-31), which added `builtinBrowserDataImportEnabled`. The setting is off by default and needs `builtinBrowserEnabled` on as well. With both on, users can import another browser's cookies, and from Chrome-based browsers they can also import saved site data. Claude can then use those sites signed in as the user, so weigh that before enabling it.

Two limits apply. On Windows, Firefox is the only browser that users can import from. The setting also isn't available with the Enterprise Admin Console.